Admins with more than one Claude organization can find that a member chose a different one of them while signing in to the Claude for Microsoft 365 add-in in Excel, PowerPoint, Word, or Outlook. If add-in sign-in can't be used in the chosen organization, the add-in displays "Claude isn't available for your organization here". In this case the fix is on the member's side: ask them to select "Sign out" and go through sign-in again with the intended organization.